**If an argument in the Anthropic Terraform provider is write-only, is the secret I pass through a variable already kept out of my saved plan?**

Not unless the variable is ephemeral. A saved plan records the value of every variable that isn't ephemeral, including one that feeds a write-only argument. In the Anthropic Terraform provider, write-only arguments take secrets such as those of vault credentials and a deployment's GitHub repository, and those argument names end in `_wo`.

To keep the value out of the saved plan, add this setting to the declaration of each variable that supplies a write-only argument:

```hcl
ephemeral = true
```

Continue to treat saved plans as secrets, since they still record your other variables.